**Q: I've written plenty of Read and Edit rules for Claude Code. Can I assume `Cd` path patterns use the same gitignore-style matching?**

Only part of it carries over. `Cd` rules, which control where the `/cd` command can move the session, share the `//`, `~/`, and `/` anchors with Read and Edit rules. The matching is different: it is anchored to the whole directory path rather than gitignore-style.

Three wildcard behaviors are worth memorizing. A single `*` matches exactly one path segment. A double `**` matches across segments. A trailing `/**` also matches its named root, so `Cd(~/code/**)` covers `~/code` itself along with every directory beneath it, while `Cd(~/code/*)` covers `~/code/app` but not `~/code`.